**Q: Do I need extra code to claim fallback credit when I use the SDK's refusal middleware?**

None. Client-side fallback, the beta middleware in the Claude SDKs that resends a refused Messages API request to the next model you've listed, redeems fallback credit on your behalf. The practical effect shows up with cached conversations: when the request is retried on the fallback model, the conversation isn't billed as a second cache write. This doesn't make the retry free, since each retry is a separate request at the fallback model's prices. Handling fallback credit yourself comes up when you write your own retry, which is the route for direct HTTP callers and for custom retry logic.